The base URL and the credential are the two settings that every LLM gateway connection in Claude Code needs. An LLM gateway is a proxy that your organization runs between Claude Code and the model provider. The base URL goes in the `ANTHROPIC_BASE_URL` environment variable. The credential is either a key or token string, or a command that fetches one. Both come from your gateway team.